**Q: How should I fill in `jwks` when registering Microsoft Entra ID as a token issuer for the Claude API? Also, can one record cover our staging and production tenants?**

Use discovery mode. A federation issuer is the record in Anthropic's Workload Identity Federation that describes who issues the tokens your workloads present. Entra publishes an OpenID Connect (OIDC) discovery document at its tenant-specific issuer URL, so the field is simply:

```json
"jwks": { "type": "discovery" }
```

As for sharing a record, you can't. The issuer URL contains the tenant ID, for example `https://login.microsoftonline.com/<TENANT_ID>/v2.0` for v2.0 tokens, and every Microsoft Entra tenant that you federate needs an issuer record of its own. Separate staging and production tenants therefore mean two issuers, each in discovery mode.